**Retrieval Augmented Generation (RAG) in Claude projects**

RAG is the process that lets Claude projects scale to large knowledge bases. When a project's uploaded knowledge approaches the context window limit, Claude automatically stops loading everything at once. It searches the project's files instead and retrieves only what is relevant to the question, with no need for the user to say which file to look at. This expands capacity by up to 10x while maintaining response quality. A visual indicator may appear when a project is RAG-enabled, but uploading documents, chatting and getting context-aware responses should feel the same.